**The Owner's role in adding tunnel connectors**

An Owner, meaning an Owner or Primary Owner of the Claude Enterprise organization, is the person who adds the custom connector for an MCP server behind an MCP tunnel. The engineer who deployed the tunnel stack supplies the details. The Owner needs the connector URL, the authentication settings to choose and, if there is one, the OAuth client ID.